Being listed in one of your organization's Safety Cases is the condition that makes a message readable by access token on Claude Platform. A message that appears in none of those cases stays out of the token's reach. The rule governs tokens that carry the `flagged_messages:read` scope, which teams use with the Safety Cases API (beta) to read the flagged messages in a case that Anthropic has sent them for investigation.